Handling for the two `402` billing errors and the `403` codes belongs on every customer-billed request in Claude Platform OAuth linked billing (beta), even one sent right after a successful link check. Skipping it assumes that an active connection guarantees billing, and no such guarantee exists. The value that invites this assumption is `connected`, which `GET /v1/user_profiles/{id}` returns in `connection_status.type` and the Claude Console shows as **Linked**.